**Self-test: driving a Claude Managed Agents session with `ant`**

Answer each question before reading the explanation. All of them concern the `ant` CLI and a session whose ID is `session_01JZCh78XvmxJjiXVy3oSi7K`.

**1. The session has been created. Which command delivers a prompt to the agent, and where does its ID argument come from?**

The prompt travels as an event of type `user.message`, whose `content` holds a text block. The value for `--session-id` is the `id` that `ant beta:sessions create` returned.

```bash
ant beta:sessions:events send \
  --session-id session_01JZCh78XvmxJjiXVy3oSi7K \
  --event '{type: user.message, content: [{type: text, text: "Summarize the benefits of type safety in one sentence."}]}'
```

**2. You want to see activity while the session is still running. What do you run?**

Use the stream command, which puts each event on stdout at the moment it arrives:

```bash
ant beta:sessions:events stream --session-id session_01JZCh78XvmxJjiXVy3oSi7K --format jsonl
```

**3. A colleague runs `ant beta:sessions:events list` in a terminal and gets an interactive explorer. Is something broken?**

Nothing is broken. The explorer is the default for list commands in a terminal. Adding `--format auto` overrides it.

**4. One of these commands gets an error back from the Claude API. What is printed, on which stream, and with what exit code?**

The CLI shows the request's method and URL along with the response status, and the response body comes after that. Stderr receives all of it. The exit code is 1, which a calling script can test.